**Workflow tooling as a clue for Claude Code automations**

When a repository contains OpenAPI, JSDoc or docstrings, documentation skills become candidates. Mentions of Linear or Jira suggest an MCP server for the issue tracker, and a GitHub Actions or CircleCI pipeline suggests the GitHub MCP server. Test configuration for Jest, pytest or Playwright feeds recommendations for testing hooks (automatic actions on tool events) and subagents (parallel reviewers or analyzers). Claude applies these four links under the `claude-automation-recommender` skill, found in the claude-code-setup plugin of anthropics/claude-plugins-official.